Tom has a client couple arriving tomorrow and wants a printable copy of his estate meeting prep, yet what he received was a plain text file. He used the estate-and-tax-brief skill from Anthropic's Claude for Financial Advisors plugin, where markdown is the first-pass deliverable. The skill tells Claude to write the brief to a markdown file first, then ask in its closing chat message whether the advisor would like it converted to .docx or .pdf.

Claude is instructed to create neither format unless the advisor asks. The stated reason is speed: those heavy formats are materially slower to produce, so they are made only on request. Tom gets his printable version by answering the format question and saying which of the two he wants. Format conversion is one of the skill's approval gates, along with CRM writes.